**Replayed count first, drop count second**

The replayed count says how many `thinking` blocks from earlier turns were actually sent back to the Claude API in a measurement run. It decides whether the drop count means anything, because the preserved-thinking prefix check, which verifies that the conversation before a replayed block is unchanged, only has work to do when blocks are replayed. Three kinds of traffic give it nothing: opening requests, which have no history; short turns, which may produce no thinking block; and harnesses that strip thinking before resending. Check this number ahead of the drop count on every run.